**What does Claude Platform actually give me as a developer?**

*My team uses Claude Code every day, and my manager asked whether we could put that kind of model inside our own product.*

You can. Claude Platform offers programmatic access to the same Claude models that claude.ai and Claude Code use, so your application can call them from its own code. There are two ways to build on them. With the Messages API, you reach the models directly and run your own agent loop, meaning the repeated cycle of calling the model and executing tools. With Claude Managed Agents, Anthropic runs that loop, the tools and the sandbox for you. Whichever route your product takes, the models come from Claude Platform.